**I set the long cache TTL for a report that runs each morning and each evening, yet both runs start cold. Bug?**

That is expected behavior. Claude prompt caching offers two lifetimes (TTLs), 5 minutes and 1 hour, and when requests sharing a prefix start more than an hour apart, the entry is gone before the next one arrives under either setting. With `"ttl": "1h"` you are paying the 2× write price for an entry that expires long before the evening run can read it.

Two choices remain for gaps this long. You can re-warm the cache on a schedule, also called pre-warming, so that an entry exists when the real request comes. Or you can accept the cold miss and let each run process the prompt without a cache hit.